Plain text documents and custom content documents are two document types that the Claude Messages API began to support on January 23, 2025. Anthropic added both in a single update. The citations capability, which allowed Claude to provide source attribution for information, launched in the Claude API on that date as well.